One key for every organization under a parent, or one key per organization? When you replace a Claude Admin API key that reads beyond its own organization, the parent's setup answers this. Separate keys are the route unless the parent both includes a Claude Enterprise organization and has the required enrollment. With both, you create a single cross-organization key at admin.claude.com, on the API keys page under **Identity and access**. The enrollment is in Centralized Management.